**Q: I'm submitting my remote MCP server to the Claude connector directory and want Anthropic to keep my OAuth client ID and secret. Where do those go?**

That authentication type is Anthropic-held client credentials (`oauth_anthropic_creds`). You enter the client in the **How users authenticate** section of the developer portal when you submit:

1. Under **Authentication requirement**, select **Always required** or **Required when the server asks**.
2. Under **Authentication methods**, find the **OAuth sign-in** card. Click **Add OAuth sign-in** if there is none.
3. Under **OAuth client**, select **Anthropic-held client credentials** and fill in **Client ID**.
4. Under **Client secret**, select **Anthropic holds a client secret** and enter the secret.

This type can't be used on a listing with a URL pattern, where each customer enters their own server URL.